Before swapping signers for a catering company's menu-costing assistant, a developer notes the old signer as "the one from last year." A note like that won't reliably tell two entries apart when one has to be retired.

A Claude Enterprise MCP tunnel's replacement procedure identifies the old certificate authority (CA) by its fingerprint. When you supplied the server certificate yourself, use the `ca.crt` of the CA that signed the deployed `tls.crt`. In the directory that holds that `ca.crt`, run this command in a terminal with OpenSSL 3:

```bash
openssl x509 -in ca.crt -noout -fingerprint -sha256 | cut -d= -f2 | tr -d : | tr A-F a-f
```

The output is the SHA-256 fingerprint in lowercase, with no colons. Save it in your records. At the end, after a tool-call test passes, an Owner uses this fingerprint to pick the CA to revoke under **Certificates**.